**Q: I figured the plugin allowlist only touched remote servers, but after I set it our plugins' local servers stopped too. Did I misconfigure something?**

No, that is how `allowedPluginMcpServers` works in Claude Desktop on 3P (third-party deployments, version 2.2553.0 and later). Its entries are URL patterns for remote MCP servers, and once the key is set, no entry can allow a plugin's local (`stdio`) server. Claude Code also connects no server that a user or a project configures.

Check your hooks before you roll this out: if a hook checks an action through one of these stopped servers, the action goes ahead by default. Note also that Claude Code managed settings usually win over this key without `parentSettingsBehavior: merge`.